A colleague told Marcus that an old token issuer had been retired, yet it does not appear when he lists issuers in Terraform. He wants to see the retired ones as well, and he needs no more than twenty results for a quick look.

Both needs are covered by the two optional arguments of the `anthropic_federation_issuers` data source in the Anthropic Terraform provider. `include_archived` is a Boolean that includes archived resources, and it defaults to false, which explains why Marcus saw nothing. `max_items` is a Number that sets the maximum number of items to fetch.

```hcl
data "anthropic_federation_issuers" "sample" {
  include_archived = true
  max_items        = 20
}
```

A value of 0 for `max_items` does not return an empty list. When `max_items` is 0 or left unset, all items are fetched.